Someone can be counted under "Blocked right now" in Claude Enterprise's Organization settings > Usage yet add nothing to "Member-days lost this month" or to the time-at-limit chart. Those two measures cover only members who had a limit greater than $0 and then hit it. The person left out has an extra-usage spend limit of $0, a value that switches extra usage off for them completely.